Wanting to see per-person usage at the proxy that fronts his company's Amazon Bedrock account, a site reliability engineer edits `gateway.yaml` and restarts the Claude apps gateway. It exits at startup with `Unrecognized key(s) in object: 'forward_user_identity'`.

He put the setting, which names each developer to a proxy, on an Amazon Bedrock upstream, and that causes the exit. A proxy in front of Bedrock should be listed as a `provider: anthropic` upstream:

```yaml
upstreams:
  - provider: anthropic
    base_url: https://upstream-gateway.internal.example.com
    auth:
      api_key: ${PROXY_KEY}
    forward_user_identity: true
```

The gateway sends such an upstream the Anthropic Messages format, so his proxy has to translate requests for Bedrock. The setting requires Claude Code v2.1.233 or later on the gateway, and `base_url` must be a proxy his company operates, because developer emails go to it.